**Uploading source maps and recording deploys in Sentry**

Source maps and debug files are uploaded to a Sentry release as a `multipart/form-data` POST to the release's `files/` path. Recording a deploy uses a POST to `deploys/` with the body shown below, and a GET on the same path lists deploys. To see which files changed in the release, read `commitfiles/`. According to the sentry-api skill in Anthropic's claude-tag-plugins repository, all of these sit under `/api/0/organizations/{org}/releases/{version}/`.

```
POST /api/0/organizations/{org}/releases/{version}/deploys/
{"environment","name","url","dateStarted","dateFinished"}
```